**`egress.mode: fqdnGke`**

`fqdnGke` is a value of the `egress.mode` setting in `cma-sandboxes`, the Helm chart that gives each Claude Managed Agents (beta) session its own sandbox pod on Kubernetes. With this value, a sandbox can connect only to port 443, and only on the hosts named in `egress.fqdnGke.hosts`. The mode is available on Google Kubernetes Engine (GKE) with Dataplane V2. GKE clusters that lack Dataplane V2, along with all other clusters, have the default egress mode and no alternative.